**Why an MCP task that once existed can come back as "not found"**

A client asking about an older MCP task may receive this reply:

```json
{
  "jsonrpc": "2.0",
  "id": 70,
  "error": {
    "code": -32602,
    "message": "Failed to retrieve task: Task not found"
  }
}
```

The task may simply have expired and been purged. Servers have no duty to hold tasks forever, and reporting a purged task as not found is compliant. Another example message, "Failed to retrieve task: Task has expired", carries the same `-32602` code. This behavior is specified in SEP-2663, the Tasks Extension proposal created 2026-04-27, whose Final text does not reflect changes made later in the current MCP specification.